**`BetaToolUseBlock.Input` (Anthropic C# SDK, beta)**

`BetaToolUseBlock.Input` holds the arguments of a tool call in a beta Claude API response. Its type is `IReadOnlyDictionary<string, JsonElement>`, a read-only map from argument name to JSON value. After narrowing a `BetaContentBlock` with `TryPickToolUse`, index `Input` by key and call the `JsonElement` extractor that matches the value, such as `GetInt32()` or `GetString()`.

```csharp
if (block.TryPickToolUse(out BetaToolUseBlock? tu))
{
    int a = tu.Input["a"].GetInt32();
    string s = tu.Input["name"].GetString()!;
}
```